`Fallbacks` is the Anthropic Go SDK parameter that enables server-side refusal fallbacks for Claude Fable 5.2 (`claude-fable-5-2`), letting a fallback model re-serve a policy decline in the same call. It is sent on `client.Beta.Messages.New` along with the `anthropic.AnthropicBetaServerSideFallback2026_07_01` beta. The feature is documented only for the Claude API and Claude Models on Google Cloud (Anthropic managed).

```go
Betas: []anthropic.AnthropicBeta{anthropic.AnthropicBetaServerSideFallback2026_07_01},
Fallbacks: anthropic.BetaFallbacksParamUnion{
    OfBetaFallbackArray: []anthropic.BetaFallbackParam{{Model: anthropic.ModelClaudeOpus4_8}},
},
```